A teacher who codes in Java is writing a console flashcard trainer that asks Claude for memory hints. The request succeeds and she holds a response object, but she wants only the hint's words on the screen.

In the Anthropic Java SDK, the `Message` returned by Claude's Messages API carries its reply as content blocks, reached through `message.content()`. Each block has a `text()` accessor that returns an optional value, present when the block is a text block. Calling `ifPresent` on it runs the print only for those blocks, and a second `text()` call on the text block yields the words themselves.

```java
Message message = client.messages().create(params);
for (var block : message.content()) {
    block.text().ifPresent(textBlock -> IO.println(textBlock.text()));
}
```

Here `client` comes from `AnthropicOkHttpClient.fromEnv()`, and `params` is built with `MessageCreateParams.builder()`.